**Claude Platform authentication options**

Claude Platform's authentication options include CLI sign-in, Workload Identity Federation, App Attest, and API keys. App Attest is the option for iOS and macOS apps that call the Claude API directly from a physical device: Apple's App Attest service proves that the installation is genuine, and Anthropic issues a workspace-scoped token that expires after 1 hour. Apps use it through the Claude for Foundation Models Swift package, which is in beta and requires the OS 27 betas. An API key takes its place during development in the Simulator, which cannot perform App Attest.